# Worked example: from a 401 to authorization server metadata in MCP

Authorization server discovery in the Model Context Protocol (MCP), specification version 2026-07-28, is how a server advertises its authorization servers and how a client learns their endpoints and capabilities. This example follows a client connecting to `https://example.com/public/mcp`.

**Step 1.** The client sends a request without a token and receives `HTTP 401 Unauthorized`. Every MCP client must be able to respond appropriately to this status and to parse the `WWW-Authenticate` header.

**Step 2.** The header here carries two parameters. `scope`, which servers can include, indicates the scopes required to access the resource. `resource_metadata` gives the URL of the server's Protected Resource Metadata document (RFC 9728).

**Step 3.** Because `resource_metadata` is present, the client must use it. Had it been absent, the client would have been required to request `https://example.com/.well-known/oauth-protected-resource/public/mcp` and then `https://example.com/.well-known/oauth-protected-resource`. Clients must support both routes.

**Step 4.** From the `authorization_servers` field, the client selects an authorization server whose issuer URL is `https://auth.example.com/tenant1`. That URL has a path component, so three endpoints apply, in this priority order:

1. `https://auth.example.com/.well-known/oauth-authorization-server/tenant1` is OAuth 2.0 Authorization Server Metadata with path insertion.
2. `https://auth.example.com/.well-known/openid-configuration/tenant1` is OpenID Connect Discovery 1.0 with path insertion.
3. `https://auth.example.com/tenant1/.well-known/openid-configuration` is OpenID Connect Discovery 1.0 with path appending.

**Step 5.** Suppose the first URL returns nothing and the second returns a document. The client confirms that its `issuer` is identical to `https://auth.example.com/tenant1` before using it.